# `"drop_block"`, tokens and the prompt cache

Setting `thinking.block_binding.prefix_mismatch_behavior` to `"drop_block"` (beta header `thinking-binding-controls-2026-08-01`) makes the Claude API discard invalid thinking blocks, and that carries two costs. Preserved-thinking models such as `claude-sonnet-5-5` can spend more output tokens working out reasoning they can no longer read. The prompt cache is also invalidated from the first dropped block onward. If your code changes something on every turn, each turn loses the earlier turns' thinking and the increase recurs. Run evals on your own workload before depending on this setting.